An agent on the Claude Messages API might start a slow tool call, have its message thread summarized at the token trigger, and open a fresh thread from the summary while the call is still in progress. When the result finally comes, the fresh thread has no way to take it. This restriction applies to async tools combined with beta threshold compaction (the `compact_20260112` edit) on message threads.